Get Tunnel Certificate is a deprecated Claude API endpoint found among the beta organization Tunnel Certificates operations, under MCP tunnels. Its method is GET, and its path holds two placeholders, `{tunnel_id}` for the tunnel and `{certificate_id}` for the certificate:

```
GET /v1/organizations/tunnels/{tunnel_id}/certificates/{certificate_id}
```

The trailing `{certificate_id}` distinguishes it from the path of List Tunnel Certificates, which is also deprecated.